**Message threads leave the application as the source of truth**

A message thread (beta) lets the Claude Messages API hold a conversation briefly, but it does not replace the application's own record. Keep every message yourself, Claude's replies included. Build the replay path, which resends the full conversation in a new create request, from the start. The reason is that no response indicates whether the API stored that turn.